**I'm new to this. My custom component in the claude-agent-sdk-demos email agent shows a row of category buttons, and I'd love for a click to actually do something on the agent side. How do I wire that up?**

Call the `onAction` prop from the button's click handler. In the UI State and Components Specification for the email agent in `anthropics/claude-agent-sdk-demos`, each React component receives `onAction` alongside `state`. The first argument is the name of the action to run, and the second is an object of parameters. The spending chart example does this in TypeScript when a category is clicked:

```typescript
const handleCategoryClick = (category: string) => {
  onAction('filter_by_category', { category });
};

// in the JSX, for each category name:
<button key={name} onClick={() => handleCategoryClick(name)}>
  {name}
</button>
```

Clicking a button triggers the `filter_by_category` action and passes it that button's category.